While designing a schema for a contract-generation service, a developer adds a fixed-length text column for the value that lets a cut-off Claude response continue. He also plans to pass that value between services in an HTTP header.

Both choices are risky. The value is a resumption token from Resumable Messages, a beta of the Claude Messages API enabled with `resumption-2026-10-08`. Its size isn't fixed: the token grows with the incomplete block, meaning the block that Claude hadn't finished when the response stopped. A length that fits during small tests may not fit a long contract.

He should keep the token out of any column or header that has a size limit and use storage without one. The token also counts toward the request size limit, so it adds to the total size of the resuming request.